**The `/resume` picker in Claude Code 2.1.69**

The `/resume` picker in Claude Code was changed in version 2.1.69 to show the most recent prompt instead of the first one. According to the changelog, this also resolved some titles appearing as `(session)`. The same version changed resuming after compaction, the summarizing of a conversation, so that it no longer produces a preamble recap before continuing.